A service account does not have to be added to the default workspace to belong to it, because each one is implicitly a member there as `workspace_user`. The reason to add it explicitly is to give it a chosen role, for example `"workspace_developer"`. In the Claude API, that is done with the beta Create Service Account Workspace Member endpoint, `POST /v1/organizations/workspaces/{workspace_id}/service_accounts`, pointed at the default workspace.